Someone looking for a Claude Academy course that starts by introducing the Claude Platform and moves on to agents can take Claude Platform 101. Its first group of lessons is called "What is the Claude Platform?". Three groups about agents come next: "Teaching your agent", "Extending your agent" and "Managed Agents". The fifth group is "Building with Claude Code", and a quiz follows it.